`qodo-pr-resolver` is the skill in the Qodo plugin for Claude Code that deals with pull request feedback. It fetches the AI-generated review comments that Qodo has made on the pull request for the current branch. The user then fixes the issues either interactively, one by one, or in batch mode, all at once. The skill is run with this command:

```
/qodo-pr-resolver
```